Anthropic's case study on Mintlify, the developer documentation platform, led with four results achieved with Claude. Mintlify's AI assistant resolved 67% of documentation queries without human intervention. Engineering code output per engineer increased 3-4x. Documentation bugs and outdated content fell by 40%. Time-to-market for new features was 50% faster.